**`to_bedrock_tools`**

`to_bedrock_tools` is a function in `core/bedrock.py` in the Python project of the Claude Academy course "Claude with Amazon Bedrock". It translates MCP tool definitions into the format that Claude on Amazon Bedrock understands. The function exists because the MCP spec's tool schema format differs slightly from what Bedrock requires. It is already included in the project and handles the conversion automatically.